**Q: First time building a coding agent, and I'm using Claude Sonnet 5.5. Which starting settings make sense?**

Three settings matter at the start.

* **Effort**, which controls how much the model thinks. For agentic coding and multistep tool use, begin at `medium` when tasks are well specified, and move to `high` for harder or longer ones. The Claude API default is `high`, so `medium` has to be set explicitly.
* **`max_tokens`.** For agentic coding, set it to 128,000, the maximum for Claude Sonnet 5.5. Thinking counts toward this limit along with the reply.
* **Streaming.** Stream the response when you do agentic coding with that limit.

Keep in mind that at `low` and `medium` effort, Claude Sonnet 5.5 is more likely to stop and check in with the user before a long agentic task is complete.